The person who follows up with first-time guests at a church keeps track of them with lists, workflows and fields. She is checking whether talking to Claude about her church data would cover those three things. The Planning Center listing in the Claude marketplace names two tools for each. The list tools are `people_lists` and `people_list_results`. The workflow tools are `people_workflow_cards` and `people_workflow_categories`. The field tools are `people_field_data` and `people_field_definitions`. All six carry the `people_` prefix, which nineteen of the 24 listed tools share. She starts from the "Add to Claude" button on the listing and connects with her own Planning Center account, so Claude only sees what her Planning Center permissions allow.